**I run a travel app where people chat with Claude about their trips. They can type anything, so I assumed we're promptable. Am I missing something?**

Possibly. Free typing settles only the instructions side. The second classification question concerns output: can your customers get back whatever they ask for?

Output is open-ended when they can get Claude to produce almost anything, for instance code, essays, or a video of any scene. It is limited when they receive only what your product allows, such as listings from your catalog or answers about their own bookings.

If travelers can get nothing beyond answers about their bookings, and your product enforces that with guardrails, the offering is non-promptable. If they can also get an essay or some code out of the chat, both sides are open-ended and it is promptable.